Backend developer Amara has been copying personal tokens onto runner machines so that Claude Code sessions can use GitHub, and she wants to stop.

Anthropic-managed git fits: it is the git access that claude.ai sets up for a session. It applies on runners, the pods, VMs, or containers that take sessions, started with the flag `--use-anthropic-git-proxy` or this environment variable:

```
CLAUDE_RUNNER_USE_GIT_PROXY=1
```

In a session that uses Anthropic-managed git, the self-hosted Agent Proxy relays the session's GitHub traffic to Anthropic, and Anthropic makes each request with the session's Anthropic-managed git access. This works for `git`, `gh`, and any other program in the session that trusts the proxy's interception CA, the certificate authority that lets the proxy decrypt sessions' requests. Anthropic receives relayed requests with their bodies, plus GitHub's responses.